"Ship the login now, and we'll settle the address afterwards," says the owner of a furniture-restoration quoting tool, who hasn't chosen between two subdomains for its homepage.

Settle it first. Before an OAuth app for Sign in with Claude (in beta) is published from the Claude Console, the homepage's hostname should be final and every redirect URI that the app needs should be registered. A redirect URI is the address that the browser returns to after sign-in. Changes made later can start a review and limit sign-in, and a new redirect URI must then be on a proven domain, one that the organization has shown it controls.

The quoting tool has a back end, so it is a confidential client. It also needs client authentication set up before publishing, using either a client secret or a signed JWT.